Using the "Payments, account numbers, and financial records" block, Anthropic's recommended system prompt text, with a Claude agent that works with payments means matching the agent to one of three cases:

- It must never pay.
- Its only payment tool waits for a person's approval.
- It is meant to send payments.

In the first case, the tool list does the work. The developer provides a tool that requests or queues a payment, which a person later releases, and provides nothing that is able to move money.